**Q: When I publish version 2 of an internal plugin through the Plugins API, is it just the files that our Claude Enterprise key encrypts, or the release notes as well?**

Both, along with other details of the version. In a Claude Enterprise organization with a customer-managed encryption key (CMEK), these parts of each plugin version in the Plugins API are encrypted with your key:

- Display name
- Description
- Version number
- Release notes
- Files
- List of components, such as the plugin's skills and commands

So the notes you write for version 2, its version number, and the list of commands it ships are under your key just as its files are.